**Q: We've shipped several Electron integrations and teardown is where we pay close attention. In the Zoom plugin's flow, does leaving the meeting finish the job, or is there more?**

There is more. The Electron Meeting Embed use case in the partner-built Zoom plugin for Claude ends its typical flow with this step: "App leaves and performs explicit SDK cleanup." That fifth and final step has two parts. The Electron app leaves the Zoom meeting, and it also explicitly cleans up the Meeting SDK that it initialized earlier in the flow. Leaving alone does not complete the sequence as the plugin describes it.